An inventory forecasting job in Java is still pinned to a Claude model older than 4.6. Its maintainer wants the model to work through seasonal stock questions before answering and needs to choose how many tokens to set aside for that.

Claude models before 4.6 enable thinking with a fixed budget. In the Claude Java SDK, this is `ThinkingConfigEnabled` with `budgetTokens(N)`, passed to `.thinking(...)` on the `MessageCreateParams` builder. The number has two bounds: it must be at least 1024, and it must be less than `maxTokens`. A budget of 500 is too small, and a budget equal to `maxTokens` is too large. These builder calls satisfy both:

```java
.maxTokens(16000L)
.thinking(ThinkingConfigEnabled.builder().budgetTokens(4096L).build())
```

If the job later moves to a Claude 4.6+ model, adaptive thinking (`ThinkingConfigAdaptive`), in which Claude picks the amount itself, is the recommended mode.